**Q: Our cloud platform doesn't offer the preserved-thinking controls. How do we test, and what do we do with the 400s?**

The usual opt-in test replays requests with `drop_block`, which has the API drop thinking blocks that fail the check and report them. Where a platform doesn't offer the controls, that test does not apply. The check itself can still run, since cloud platforms enforce the binding between a thinking block and its conversation on preserved-thinking Claude models such as Claude Fable 5.2.

Recovery from a 400 caused by the check is strip-and-retry: remove the thinking and send the request again. Record the strip and persist it, since a stale block fails again on every later request that replays it.